**How to review a differentiated social studies packet**

These steps check a teacher plan and three student worksheets against rules in the social studies reference of Anthropic's `k12-lesson-differentiation` skill (repository anthropics/k12-teacher-skills).

**Step 1. Read the Below worksheet for rule R4's five failure modes.** Flag any of the following:
- Complex historical causation has been reduced to a single factor, which undermines the disciplinary thinking the standard requires.
- A question reveals the historical interpretation in its own framing.
- A fill-in-the-blank narrative has students insert only pre-given facts.
- Modern values are used to simplify the past without scaffolding historical context, which is called presentism framing.
- Sourcing is posed as multiple choice although the standard requires open analysis or argument.

**Step 2. Count embedded scaffolds task by task.** The cap is 1–2 per task and must not be exceeded. Count only what is printed directly on the task, such as an organizer, a sentence support or an annotation prompt. Leave out header-level features (a vocabulary box, sentence supports at the top of the worksheet) and teacher-side tools (tiered texts on request, conferring prompts).

**Step 3. Locate the four elements required by rule R5.** The formative check should be in the teacher plan and the per-level worksheet. The anchor activity, a task for early finishers, should be in the plan and all three worksheets. Flexible-grouping language and per-level misconception notes should be in the plan.

**Step 4. Look at the end of each worksheet.** Below, At and Above must each close with one open-ended or reflective prompt, for example "Whose perspective is missing from these sources?" Confirm that it is stored as `shared.reflect_prompt` and that every tier's **Worksheet tasks** line in the plan names it. A printed task that is missing from the plan is a failure.